**Q: As an architect, I worry that AI-generated designs come out with improvised structure. What does Pega Blueprint say about architecture, security and who controls the data?**

The listing for Pega Blueprint, an AI-powered application design tool offered as a connector in the Claude marketplace, addresses all three points. On structure, it says Blueprint designs follow established architectural patterns rather than ad-hoc structure. On security, it states that security and governance are built into the foundation of the designs. On data, it says data is kept under the customer's control. These are the listing's own statements about the product, made in general terms, and the listing does not name the specific patterns or controls involved.